**Design note: planning a cost pass for a service with interactive and nightly traffic**

Our service calls the Claude API on an interactive path and in a nightly job. We will run `/claude-api cost-optimize`, the workflow that looks at spend as a whole: request shape, caching, loop structure, output, batching, effort and model. Its first step fixes scope, quality bar and baseline, and its outputs are a cost profile and the changes themselves.

**Classifying levers.** Each proposal is labeled as one of two kinds. A free win reduces spend with no loss of output quality, while a tradeoff gives up intelligence for a lower cost.

**Prompt review.** The narrower `prompt-audit` subcommand covers just prompts, skills and tool descriptions. The cost workflow runs it under input hygiene, so we are not scheduling it separately.

**Latency.** Batch processing is a free win for quality, yet it is the lever that adds the most latency, and re-running failures at higher effort also adds time. Users wait on the interactive path, so our report lists seconds next to dollars. If response time becomes the binding constraint, the sibling workflow `latency-optimize` is the right tool.

**Reference pages.** Sizing uses figures fetched from Anthropic's Pricing and Cost Optimization pages, as per-model numbers shift with every model release. We treat published results as directional until validated on our own traffic. Any edit to conversation history follows the Preserved thinking page, which the cost guide's and cookbook's client-side prune recipes do not take into account.